Create a Telemetry Destination (`POST /v1/organizations/telemetry_destinations`, a beta organization endpoint of the Claude API) returns a destination, a registered OpenTelemetry collector endpoint, that begins in state `enabled`. No separate step is needed to switch it on. An organization can hold at most 10 telemetry destinations, and destinations in the `disabled` state are counted within those 10.